A team using Anthropic's commercial-legal plugin may have chosen "both" sides during initial setup and still need to fill in its second playbook. Another team may want to redo its sales or purchasing playbook while leaving the opposite one intact. Both situations are handled by passing `--side` to the cold-start-interview skill from anthropics/claude-for-legal, which repeats only the playbook questions for the named side:

```
/commercial-legal:cold-start-interview --side sales
```